**Q: Claude Code can't connect from my office. Some teams here use the corporate proxy and some route through an LLM gateway. Is it the same setting for both?**

No, each has its own environment variable. Behind a corporate proxy, set `HTTPS_PROXY` before launching Claude Code. If you route requests through an LLM gateway or relay, set `ANTHROPIC_BASE_URL` to the gateway's address; Claude Code then sends model requests there instead of to `api.anthropic.com`. With placeholder addresses:

```bash
# Corporate proxy
export HTTPS_PROXY="<your proxy address>"

# LLM gateway or relay
export ANTHROPIC_BASE_URL="<your gateway address>"

claude
```

Use the one that matches your route. A required proxy that isn't configured is a common cause of `Unable to connect to API` errors.